Every Friday, Kwame loses part of the afternoon hopping between his editor, Jira and Confluence to file follow-up tickets and write a status note for his QA team. Atlassian Teamwork Graph CLI, a plugin for Claude Code in the terminal or desktop, is meant to remove that switching. Atlassian's listing says users can work across their Atlassian ecosystem in natural language without changing tools, all from the coding session. The tasks it names cover his routine: drafting Jira issues from a pull request, looking up related Confluence docs, summarizing the week's work, surfacing risks and dependencies, and linking issues to epics. After installing the plugin and running `/twg-setup` to authenticate with his Atlassian account, Kwame writes these requests in plain English inside Claude Code.